Partway through a long administration session on a Claude Console organization, calls that worked earlier may come back with 401. The `org:admin` token exported to `ANTHROPIC_AUTH_TOKEN` has a short life and isn't refreshed there automatically. Step one of the recovery is to repeat the export, which obtains a replacement when the previous token has expired. That export calls the `ant` CLI's `ant auth print-credentials` command, shown here for a profile named `admin`:

```bash
export ANTHROPIC_AUTH_TOKEN=$(ant auth print-credentials --profile admin --access-token)
```